`ANTHROPIC_BASE_URL`, `ANTHROPIC_API_KEY` and `ANTHROPIC_AUTH_TOKEN` configure a model gateway for a self-hosted Claude Managed Agents server that keeps the default `anthropic` provider. The first holds the gateway's address, and either of the others holds the credential that the gateway expects. Choosing `ANTHROPIC_AUTH_TOKEN` means removing `ANTHROPIC_API_KEY` in the same change. Otherwise the server sends the key, not the token, to the gateway. Docker Compose keeps the key in `.env`. Kubernetes keeps it in the `cma-server-upstream` Secret, which has another name when the server values file has `earlierNames: true`.